After a heavy week of refactoring, freelance developer Noor wants to know whether today was unusually expensive or simply typical. She has been jotting numbers in a notebook to compare.

The `/usage` screen in Claude Code can switch time windows for her. Its keys belong to the `Settings` keybinding context. D runs `settings:periodDay`, which shows the last 24 hours in the plan breakdown. W runs `settings:periodWeek`, which shows the last 7 days. Alternating between the two gives Noor her comparison.

A third key acts on advice. F runs `settings:fixUsage`, which sends her session the `/usage` recommendations that Claude Code can apply. Two conditions govern it: the `/usage` footer must be offering a fix, and Claude Code must be v2.1.305 or later. If F seems to do nothing, Noor checks the footer and her version first.